**Troubleshooting: Claude Code isn't using the browser**

Claude Code automates a browser through the Claude in Chrome extension. When browser tasks don't start, run `/chrome` first. The command works at any point in a session, and it shows connection status, manages permissions, reconnects the extension, and selects among connected browsers.

**`/chrome` reports `Claude in Chrome is disabled by your organization's policy`.** This message appears when the organization has Zero Data Retention (ZDR) enabled for Claude Code, which makes Claude in Chrome unavailable inside Claude Code. Passing `--chrome` doesn't override this, nor does an Owner turning it on in **Organization settings > Claude in Chrome**. The extension remains usable outside Claude Code where the organization allows it.

**The extension is missing, but no install prompt appears.** Normally a prompt titled "Claude wants to use your browser" shows up when a task needs the browser and Claude Code can't detect the extension. An earlier answer of "Don't ask again" stops it in future sessions, whereas "Not now" continues that task without browser tools and leaves Claude Code free to ask in a later session. Organization configuration also suppresses the prompt in two cases: the `deniedMcpServers` managed setting blocks the `claude-in-chrome` MCP server, or a deployed `managed-mcp.json` file doesn't allow Claude in Chrome alongside the managed set.

**Claude Code runs under Windows Subsystem for Linux.** The Chrome integration isn't supported on WSL.

**Claude asks which browser to use.** More than one browser is connected and none has been chosen. Pick one at the question, or choose through `/chrome`.